**The deciding policy file in Claude Approvals**

The deciding policy file is the `.claude/approvals.yml` that Claude Approvals selects for a changed file when a repository has policy files in subdirectories. Approvals starts at the changed file's directory and walks up. It picks the first policy file that is enforcing, covers the changed file, and contains a rule with a `verdict` key that applies to that file. The selection is made separately for each changed file in the pull request.